A program officer at a funding agency has to report on what her organization's grants produced this year. Many of the projects have no journal article yet, so she has been emailing grantees one by one to ask about manuscripts.

The `search_by_funder` tool in Claude's bioRxiv connector is meant for this job. It discovers research funded by a specific organization, such as NIH, NSF or the European Commission. The funder is identified by its ROR ID, an identifier for the organization, so she includes her agency's ROR ID in the prompt and asks Claude to find all preprints it funded in the past year. The tool suits grant reviewers and funding officers who track grant-funded output. The results are preprints, which are not peer-reviewed, and she can follow up by asking Claude which of them have achieved peer-reviewed publication.